Covered Models are subject to restrictions on zero data retention when they use adaptive thinking, the Claude Platform feature in which Claude determines per request whether and how long to think. With that condition, adaptive thinking is eligible for zero data retention. It is also eligible for HIPAA readiness. The applicable endpoint is `/v1/messages`, and the feature is available on select models only.